**`defer_loading: true`**

Adding `defer_loading: true` to a tool definition withholds that tool from the initial context of a Claude 4.5 or later model until it is discovered through Claude Platform's tool search tool. The flag does not shorten the request: the complete definition still belongs in the `tools` array.

```json
{
  "name": "search_files",
  "description": "Search through files in the workspace",
  "input_schema": {
    "type": "object",
    "properties": { "query": { "type": "string" } },
    "required": ["query"]
  },
  "defer_loading": true
}
```